An organization's Org report in Claude Academy changes when membership changes. Once someone leaves the organization, their rows disappear from the report, past completions and badges included. Those rows reappear if the person rejoins with the same Claude account. Deletion works differently: when a learner deletes their Academy data or their Claude account, their rows are deleted permanently.